**Q: I just cloned anthropics/agent-sdk-workshop and I'm looking at the folders. What lives where, and where do I go if I finish early?**

The Agent SDK Workshop repository, which teaches the Claude Agent SDK for Python, is organized into four directories:

- `01-guided-demo/` holds one agent that you take through four stages by flipping switches in `config.py` and re-running it.
- `02-breakouts/` is where you pick a use case and assemble an agent from pre-built tools and sub-agents (specialist agents that the main agent delegates to).
- `extend/` contains recipes for adding your own tools, sub-agents and breakouts.
- `docs/` has the cheat sheet, the FAQ and the troubleshooting guide.

If you finish early, `extend/` is the directory meant for you.